**How do I separate "done" from "stopped early" when there's no token?**

*Both look the same to my code right now. Claude API with Resumable Messages (beta) enabled.*

Read `stop_reason`. The token lives in `stop_details.resumption` when its type is `available`, and a response without one still reports why it stopped. A value such as `end_turn` means the turn ends, so you treat this response as the last one. With `max_tokens`, `server_timeout` or `pause_turn`, the missing token means that `stop_details.resumption` has another type, such as `unavailable`. Check for `model_context_window_exceeded` as well, since it is another stop reason that a response with no token can carry. The values `tool_use`, `refusal` and `schema_enforcement_failed` each have their own handling too.